Late in a shift, a site reliability engineer called Jonas tries to modify one of his organization's Claude configuration groups for Slack with a script. He gets a 400 response and a short code he has not seen before, and he needs to know where the edit can be made.

The code is `bundle_on_call`, from the beta Claude Tag organization API, where such a group is called a Bundle. Its documented meaning is: "This Bundle is managed in claude.ai and can't be changed through the API." The HTTP status is 400, and the `details` object, `BetaBundleOnCallErrorDetails`, has a single field:

```
error_code: "bundle_on_call"
```

Jonas stops retrying, since this Bundle is not open to changes through the API, and goes to claude.ai, where it is managed.